**How to share an MCP server in Claude Code without sharing its API key**

An MCP server gives Claude Code extra tools, and many servers call an API that needs a key. At project scope, Claude Code stores the server's start command in `.mcp.json` in the repository's root folder, and the team commits that file. These steps use a room booking server named `rooms`, built with the MCP Python SDK, that reads its key from the environment variable `ROOMS_API_KEY`.

1. From the repository's root folder, add the server and leave off `--env`. At project scope, `--env` would write the key itself into `.mcp.json`, where everyone who clones the repository could read it.

```bash
claude mcp add --scope project rooms -- \
  uvx --from "mcp[cli]==2.4.0" mcp run path/to/server.py
```

2. Open `.mcp.json` and find the empty `env` field of the `rooms` entry. Write `${ROOMS_API_KEY}` there as the value, so that the file reads:

```json
{
  "mcpServers": {
    "rooms": {
      "type": "stdio",
      "command": "uvx",
      "args": ["--from", "mcp[cli]==2.4.0", "mcp", "run", "path/to/server.py"],
      "env": { "ROOMS_API_KEY": "${ROOMS_API_KEY}" }
    }
  }
}
```

3. Commit the file. It now holds the variable's name and no key.

4. Ask each teammate to set the variable to a personal API key in the shell, and to start Claude Code after that. `YOUR_KEY` stands for the real key:

```bash
export ROOMS_API_KEY=YOUR_KEY
claude
```

Teammates also need `uv` installed, because it provides `uvx`, and they need to run the booking API that the server calls. They should start `claude` in the root folder, since the relative path `path/to/server.py` isn't found from a subfolder.